# Annotated response: where ZDR approval sits in a Claude API user profile

A user profile is the Claude API record that a platform creates for each of its customers, called end customers. When end customers apply to Anthropic for zero data retention (ZDR) on Covered Models, the outcome appears inside the profile's programs. This Python SDK snippet prints them:

```python
import anthropic

client = anthropic.Anthropic()

profile = client.user_profiles.retrieve(profile_id)

print(profile.programs)
```

For an approved end customer, the response contains:

```json
{
  "programs": {
    "efs": {
      "features": {
        "data_retention_exemption": {
          "status": "active"
        }
      }
    }
  }
}
```

Reading from the outside in:

- `programs` is the object that the Python SDK exposes as `profile.programs`.
- `efs` is the program, and the exemption is nested among its `features`.
- `data_retention_exemption` is the feature that reflects ZDR approval.
- `status` decides routing. With `active`, the end customer's requests go through the workspace with ZDR, limited to internal use if that end customer also serves Claude to its own customers. With any other value, or no status, the requests stay in the workspace with 30-day retention.

Two request choices can hide the field. Listing user profiles doesn't return the status, so the snippet retrieves one profile by ID. Some betas whose names begin with `user-profiles-` omit it too, so the snippet sends none.

The response carries no reason when the status isn't `active`. To find one, begin with the end customer: ask whether their application is in review, declined, or still approved, and then whether they linked the user profile to the organization that Anthropic approved.